Before wiring Claude into a beekeeping co-op's hive-inspection journal, a volunteer wants a tiny Python script proving that the key copied from Azure works.

Anthropic's Python SDK provides `AnthropicFoundry`, the client for Claude in Microsoft Foundry. Install the SDK with `pip install -U "anthropic"`, store the key in `ANTHROPIC_FOUNDRY_API_KEY`, and run:

```python
import os
from anthropic import AnthropicFoundry

client = AnthropicFoundry(
    api_key=os.environ.get("ANTHROPIC_FOUNDRY_API_KEY"),
    resource="example-resource",
)

message = client.messages.create(
    model="claude-opus-5-6",
    max_tokens=1024,
    messages=[{"role": "user", "content": "Hello!"}],
)
print(message.content)
```

Replace `example-resource` with the name of your Foundry resource. The `model` value is the deployment name: `claude-opus-5-6` fits a Claude Opus 5.6 deployment that kept its default name, and a custom name goes there otherwise. Keep the key out of version control, since anyone holding it can call Claude through your resource.